**Searching the wrong record for key calls**

Curious about how often the company's key is called, a developer of a subtitle-editing tool scrolls through the Compliance API Activity Feed. She finds the entry for last week's key setup change but no trace of the key being used.

For customer-managed encryption keys (CMEK) on Claude Platform, the two kinds of event are recorded in different places. Changes to the CMEK configuration appear in the Activity Feed; key operations, such as wrapping or unwrapping the data keys that encrypt stored data, do not. Those belong to her cloud's audit log, which can record every operation Anthropic performs with the key. Where that logging has to be turned on, the CMEK setup page for her key management service lists it as a prerequisite, so she should confirm that it is enabled.